**When to re-enable automated deployment sync**

Finishing the last migration command isn't the signal to resume syncing. If a tool automatically applies a source to your GKE cluster, keep it disabled until that source reflects the edits you made while taking self-hosted Claude Managed Agents sandboxes from Agent Sandbox `v1alpha1` to `v1beta1`. Switch it off before the move starts, since this is one of the move's requirements. Argo CD is the typical example, though the rule covers any automated sync.